An organization looking for audit records of Claude usage will not find them on Claude Console/API, which lacks audit logs, although Claude Code has OpenTelemetry support. Claude Enterprise does keep audit logs. Retrieving audit log events, or transcripts of sessions that ran locally in the CLI or in Desktop, goes through the Compliance API, where those transcripts are available for Enterprise plans.